Nadia tests a desktop app with Claude Code's computer use feature. She approved it in the morning, went to a long meeting, and came back to find that the approval no longer held. She wonders how long these approvals last.

Claude Code 2.1.335 set time limits on computer use approvals. An approval ends after 2 hours without computer use. For the clipboard and system shortcuts the idle limit is shorter, at 30 minutes. A hard limit applies as well: an approval always ends 24 hours after it was given, no matter how active the session has been.

So a meeting lasting more than two hours would end Nadia's approval, a 40-minute break would end the clipboard and system shortcut approval, and steady use still runs out at 24 hours.